**Declare the wait tool on request one**

The wait tool, used with async tools in the Claude Messages API, is an entry in `tools`. Introducing it in the middle of a conversation changes `tools`, and a change there invalidates the prompt cache. The fix is a matter of timing: put the wait tool in the first request of the conversation, so that no later request has to add it.